`stop_reason` is the information attached to an `idle` Claude Managed Agents session that explains why the agent stopped working. It matters because `idle` covers several situations. The agent may be waiting for a `user.message` to continue. It may be blocked until the client sends a `user.custom_tool_result` or a `user.tool_confirmation`. It may also be paused because the session's budget cap was reached. The status looks the same in all three, so a client reads `stop_reason` to tell them apart.